**Q: Two Claude Managed Agents sessions, each in its own self-hosted sandbox, share a memory store. Session A's update synced first. Session B then edited the same memory before it synced. Does B's text get merged in?**

No. From B's side, the memory changed in the store and in the sandbox since its previous sync, which is a conflict. For a store attached with `access: "read_write"`, B's worker resolves it at the next sync by overwriting B's local file with the store's version, so the edit from B's agent is lost.

B's agent isn't informed. Its tool call succeeded, and a warning in the worker's log is the only trace. Memory stores in self-hosted sandboxes are in beta.